**Q: How expensive can reference images get on a three-segment QuickDesign video?**

The QuickDesign skill's worst case is a 3-segment video in which every segment requires a distinct prop or pose state. That can need 3 separate nano-banana image edits, costing about 72 credits, plus 3 R2V calls. R2V stands for reference-to-video, generating a clip from a reference. Claude is told to show this cost in the plan summary, so that you can choose to simplify the narrative arc if cost is a concern. At the other extreme, a pure talking-head video reuses a single source reference image throughout and needs 0 image edits.